An IAM role whose name begins with `anthropic-efs-` gets no S3 access to a customer-held Enterprise Frontier Safeguards (EFS) bucket built from Anthropic's CloudFormation template unless it meets three conditions: it belongs to the bucket's AWS account, it has no path, and its name fits `anthropic-efs-${RoleDigest}-*` (RoleDigest being the stack's 20-character role-name value). Two bucket policy statements deny `s3:*` to enforce this. `OnlyThisStacksAnthropicRoles` handles other accounts and other digests, and `NoAnthropicRoleUnderAPath` handles roles under a path with this condition:

```yaml
Condition:
  ArnLike:
    aws:PrincipalArn: {"Fn::Sub": "arn:${AWS::Partition}:iam::*:role/*/anthropic-efs-*"}
```